**Memo: what a Pause button has to respect in a Claude Managed Agents app (beta)**

Our Pause button interrupts a session in which the agent may have dynamic workflow runs open. A run is open between its `workflow_run.created` and `workflow_run.status_ended` events. The interface must follow these rules before it shows "Finished".

**A paused run blocks "Finished".** The interrupt can pause a run, and the session may then leave `running`. The run is nevertheless open and its work incomplete. Treating that idle as the end would be premature.

**The idle we cause needs a second look.** Normally the work is done at the first `session.status_idle` with `stop_reason` `end_turn` and no open run, because the agent must read a finished run's ending notice before that idle is emitted. An idle produced by our own request gives no such evidence. Ask whether a run has ended since the last idle that counted:

- If one has, wait for a later idle. After an interrupt, only an idle that follows our next `user.message` or `user.define_outcome` counts.
- If none has, handle the idle as we would any other.

**Reloading while paused.** Users close the tab and come back. The API offers no list of runs, so the app rebuilds its state from the session's events. Filtering with `types[]` on `workflow_run.created` and `workflow_run.status_ended` yields the open runs, and including `workflow_run.status_running` and `workflow_run.status_idle` shows which are idle. The interrupted run might still show as running.